**Q: The script I use for `awsCredentialExport` in Claude Code doesn't return an expiry time. Is that an error, and how long will my Bedrock credentials be kept?**

It isn't an error, since `Expiration` is optional in the JSON that an `awsCredentialExport` command prints. Without it, Claude Code caches the credentials for one hour. If the command does return a valid ISO 8601 `Expiration`, Claude Code caches them until five minutes before that time instead. For example, with this value the cached credentials are used until 23:55 UTC on 31 December 2025:

```json
"Expiration": "2026-01-01T00:00:00Z"
```